**Q: I've spent months getting Claude set up the way I like, with my apps hooked in and everything. Am I right that Claude Duet picks all that up, so I don't start from zero?**

That's right. Claude Duet, Anthropic's app in which Claude works as a proactive agent, brings over three things from your existing Claude account: your memory, your skills, and your connected apps. Anthropic treats that context as the foundation of the app and says that, because of it, setup takes minimal work. The part that differs from regular Claude is the working relationship. Claude Duet reaches out to you first, and you talk with it in one continuing thread by typing or speaking.